A team member who only needs to look at where the Claude API sends OpenTelemetry spans can do so with the developer role in the Claude Console organization. Setting up a new destination (the endpoint and authentication details for an observability platform) or modifying an existing one is a different matter. For those actions, the person must hold the organization's admin role.